**Finding `built_in` on the "Project Editor" role**

The value `built_in` sits one level down in the example RBAC (role-based access control) Role returned by Get RBAC Role, a beta Claude API endpoint restricted to Claude Enterprise organizations. The top-level `type` of that role, whose `display_name` is "Project Editor", is `"rbac_role"`. Code that wants `built_in` reads the nested `type` instead, as in `"source": {"type": "built_in"}`. The object that holds this nested field is named `source`.